Jonas, an event planner, had Claude build an interactive seating chart that is saved on his computer. He spots a mistake while looking at it and wants to pass feedback to Claude from the chart itself.

The chart is a live artifact, and Claude Desktop on third-party (3P) supports comments on it in two places. From version 20.3155.0, when the live artifact is open beside its chat or task, Jonas clicks **Comment** and his comment goes into the message box for Claude.

From version 20.10192.0, he can also comment on the live artifact's own page. Claude Desktop then opens the chat or task that the comment goes to. If Jonas has archived or deleted that task, the comment starts a new task.